**Questions and answers: symlinks and read rules in Anthropic Sandbox Runtime on Linux**

Anthropic Sandbox Runtime (srt) blocks reads with `denyRead` and re-allows them with `allowRead`. On Linux it expands glob patterns in those arrays into concrete paths, which raises questions about symbolic links.

*Does a `denyRead` glob follow symlinked directories?*
Yes, they are descended. Every `denyRead` mount is placed where the path really is, and bubblewrap 0.12 and later refuse to mount on a symlink. An entry reached through a link is therefore denied under every name that leads to it.

*What about a link that points back up the tree?*
It is not descended. It denies what it reaches only when the link itself is a match. A link that resolves to nothing is skipped.

*And if the link's target cannot be looked at?*
The link is not followed, for instance when a directory above the target is not searchable. If the pattern would only pass through the link, nothing is denied for it and the content behind it stays unmasked. If the link is itself matched, it is denied under its own spelling.

*Do `allowRead` globs behave the same way?*
No. They are not expanded through symlinks and match the link itself. An `allowRead` or `allowWrite` path is bound back over a denied directory only at its real location, which keeps any directory from showing under a second name. Beneath a denied directory mounted as a tmpfs, entries that the deny pattern matches stay masked after the bind, so under a `/**` pattern only later-created content is readable.

*How does `denyRead: ["/"]` treat links such as `/bin`?*
It denies each directory in `/` apart from `/proc`, `/dev` and `/sys`. A symlink there, like `/bin` or `/lib` on a usr-merged system, gets no mount of its own, since its target is denied along with the directory holding it.